Phase 5 of the agent implementation workflow in Anthropic's Zero Trust for AI Agents guide is titled "Secure tool access." The guide calls tool access one of the highest-risk surfaces in agentic deployments, since a single compromised agent can cause widespread damage when tool capabilities lack proper controls. Five controls make up the phase: tool allow-listing, capability restrictions, parameter validation, sandbox execution and approval escalation.